**Which device policy keys does Anthropic suggest for Cowork under HIPAA? If I copy them, am I done?**

Anthropic's sample Claude Desktop policy, the settings a device management tool installs on each computer, sets four keys for Cowork (local mode) under the HIPAA configuration on Claude Enterprise:

| Key | Value |
| :- | :- |
| `forceLoginOrgUUID` | Your organization ID |
| `isLocalDevMcpEnabled` | `false` |
| `isDesktopExtensionEnabled` | `false` |
| `otlpContentCapture` | `[]` |

Copying them doesn't finish the job, because the sample is a recommended starting point. Your organization is responsible for deciding what its environment needs and confirming that its configuration meets those needs. Before deploying, check that `otlpContentCapture` is the two characters `[]` rather than an empty string, and that the organization ID is readable, since an unreadable one blocks everyone from the app on that computer.